Pausing and unpausing are not symmetrical for agent schedules on self-hosted Claude Managed Agents. An administrator who pauses a teammate's scheduled deployment, which runs an agent at set times, can't resume it afterward, because only the creator can unpause. The creator is likewise the only one who can make updates or start a manual run. For other people's deployments, an administrator's reach covers reading, pausing, and archiving.